**Decision guide: which Claude model should you try first?**

*You are building an agent and have no measurements yet.* For most agent workloads on the Claude Platform, begin with the newest Claude Opus model, leave effort (the request setting that trades cost for intelligence) at its default, and measure the result on your own workload.

*Your work is high in volume or sensitive to latency, and you can check the outputs.* Claude Haiku 5.5 fits this case. On the GPQA Diamond benchmark at `medium`, its default, it reached 85% accuracy where Claude Opus 5.5 and Claude Sonnet 5.5 each reached 91%. A correct answer from Haiku 5.5 cost roughly a twentieth of one from Opus 5.5 and roughly a tenth of one from Sonnet 5.5.

*The work involves demanding reasoning or long-horizon agentic runs.* Choose Claude Fable 5.2. It is also the next step when you have raised effort on the newest Opus model and your evals still miss the bar.

*You are about to send traffic to a model you haven't used.* Look up that model's data retention requirements first. Some models carry them, and Claude Fable 5.2 is one.

"Default effort" does not mean the same level everywhere, so note what each candidate runs at:

| Model | Default effort |
| --- | --- |
| Claude Haiku 5.5 | `medium` |
| Claude Sonnet 5.5 | `high` |
| Claude Opus 5.5 | `medium` |
| Claude Fable 5.1 | `high` |
| Claude Fable 5.2 (Messages API) | `high` |